Staff at a university press sign in to Claude with their work login, an arrangement that took the systems administrator, Helen, a week to set up with the team that controls the company's web domain. With a change of seat types announced, she wonders whether she must prove ownership of the domain again and rebuild the login connection.

Neither task is needed. On Claude Enterprise, SSO (single sign-on) configuration and domain verification are org-level settings. Anthropic's migration from Standard and Premium seats to the single Claude Enterprise seat leaves them completely unaffected, and the organization itself, with its UUID, stays the same.

Helen's attention is better spent elsewhere. If the press provisions users through SCIM with group mappings enabled, she should confirm after the migration that group assignments reference the new seat type. She should also ask all employees to log out and back in.